**The `/smb-onboard` command**

`/smb-onboard` is the onboarding command of the Claude for Small Business plugin, a set of small business workflows in the Claude marketplace. The owner runs it after installing the plugin:

```
/smb-onboard
```

Claude then learns the business and helps the owner connect their tools. Saying "set me up" to Claude works as a plain-language alternative to typing the command.